**Two length limits on tool names: 128 and 200 characters**

Tool names in Claude Code can run into two separate length limits, and each one has its own request error. A limit of 128 characters is reported against the field `tools.N.custom.name`, and a limit of 200 characters is reported against the field `tool_use.name`. The numbers are not interchangeable, so the field named in the error identifies which one applies. The exact wordings are:

```
tools.N.custom.name: String should have at most 128 characters
tool_use.name: String should have at most 200 characters
```